# Troubleshooting: the setup log doesn't end with `init completed successfully`

**Context.** On a Claude Enterprise MCP tunnel deployed with Docker Compose, the `setup` service prepares the proxy's server certificate. That closing line marks a good run.

**If you chose "Setup token".** Here setup writes its certificate authority (CA) and the server certificate into `data/`, and it adds the CA through the tunnel certificate API, which is in beta. Leave `data/` in place after a failure, because setup keeps a CA that it finds there. Correct the setup error, then repeat the same command from the deployment directory and paste the token when prompted:

```bash
(
  printf 'Setup token: '; read -rs API_TOKEN; echo
  export API_TOKEN
  docker compose run --rm -T -e API_TOKEN setup </dev/null
)
```

**If you chose "Your own CA".** Correct the setup error, and confirm that each earlier step was done:

1. The CA was added to the tunnel with an Owner.
2. `--ca-dir=/data/own-ca` replaced `--register-ca` in `docker-compose.yaml`.
3. `data/own-ca` was made with `sudo install -d -m 0700 -o 65532 -g 65532 data/own-ca`.
4. `ca.crt` and `ca.key` were copied into it with mode 0400.

The command for this option is `docker compose run --rm -T setup`.

**Should you make a fresh CA?** Under "Your own CA", reuse one that you already created for this option as long as it is active on the tunnel and setup hasn't refused it. Several clusters can share a CA this way.

**If you chose "Your own server certificate".** No setup component runs, so this log doesn't apply. Reuse still does: keep the CA made for that option if it is active, because a new CA occupies one of the tunnel's two places.